**A check before uploading a Claude Desktop `.mobileconfig` file**

An administrator who has exported a Claude Desktop configuration for Macs, and plans to deploy it as a computer-wide machine profile, has one value to verify before the upload to MDM. Don't assume that the export already contains it: open the `.mobileconfig` file, look for the value `System`, and put it in if it's missing. The field that must carry this value is `PayloadScope`.